The argument-free constructor of `Anthropic::Client`, in the Anthropic Ruby SDK, finds its Claude API credentials in the environment. It can use the `ANTHROPIC_API_KEY` variable, the `ANTHROPIC_AUTH_TOKEN` variable, or a profile that was created by running `ant auth login` with the `ant` CLI.

```ruby
require "anthropic"

client = Anthropic::Client.new
```

This form is the preferred one for local development, because the script contains no hardcoded key. With an `ant` profile, gem versions through at least 2.22.0 read the sign-in but never renew it.